Handling an approval prompt for one tool call while another call's tool is running takes a client that works on calls side by side. For Claude Managed Agents in Python, the developer contributes two coroutines with these signatures and fills in their bodies:

```python
async def call_tool(name, input): ...
async def approved_by_user(name, input): ...
```

The first runs the tool and returns its text, and the second returns whether the user approves. The pattern that awaits them is the reference custom tool loop.